**A reporting script that lost its credentials**

After moving a cost report to a new server, Aisha sees every call rejected with a 401 error and the message `invalid or revoked admin API key`. She retyped the secret from a handwritten note during the move.

The report uses a tenant usage key, the beta Claude for Government key that reads usage and estimated cost across a tenant's organizations through the Analytics API. The fix for this error is to check the key or create a new one.

Aisha first checks the value that her script sends in the `x-api-key` header. The full key is shown only once, so if she has no good copy, or the key was revoked, a tenant administrator makes another. In the tenant admin portal, they go to **Settings > Admin API keys**, select **Usage and cost reports** under **This key can read**, enter a name, click **Create key**, and copy it before clicking **Done**.